**How can `model_id_prefix` cause `model is not supported` on Amazon Bedrock? Asking about self-hosted Claude Managed Agents.**

Agents name models by their Claude API IDs, and with `inference.provider` set to `bedrock` the server looks for a newer model in Amazon Bedrock's model list. Bedrock can list the model under another ID. One example is a model that has no inference profile whose ID starts with your configured `model_id_prefix`. The server hasn't found the model in that case, so saving the agent fails with `model is not supported`.

The fix is to map the model ID, then restart your servers. The same error also appears when the server can't read the list at all, so check the list permissions and `inference.list_models` too.